**Reading what happened in a thread**

Marisol analyzes operations data for a regional grocery chain. An agent built on Anthropic's beta Managed Agents API for Amazon Bedrock worked on an inventory question overnight, and she wants to pull up what took place in one strand of that session.

That strand is a session thread, and its events are available through List Session Thread Events. The path is the thread's address followed by `/events`:

```http
GET /anthropic/v1/sessions/{session_id}/threads/{thread_id}/events
```

She supplies the session's ID and the thread's ID, and the endpoint lists the thread's events. One warning applies to the script that reads them: the result of a built-in tool call can be a `user.tool_result` event or an `agent.tool_result` event, so Marisol's script has to handle both. A sibling endpoint ending in `/stream` streams the events instead of listing them.